**A rocket reaction as the approval step**

Two human actions precede an app written entirely by an agent: someone files a GitHub issue, and a team admin marks it approved with the 🚀 reaction. Cloning the repository, writing every line of code, committing and deploying a live preview are then handled by an agent inside an AWS container, with no person authoring any of the generated app. This workflow belongs to the archived GitHub project anthropics/riv2025-long-horizon-coding-agent-demo.